**A colleague told me the two people in Federation's Code w/ Claude 2026 session placed first on a coding benchmark. Is that right?**

The first-place claim matches, but the benchmark isn't a coding one. The description of Federation's Code w/ Claude 2026 session says that a 2-person team hit #1 on Alibaba's global HS classification benchmark, which is in trade compliance. By the same account, the team was building on Claude. The ranking is the session description's claim, and Federation's CEO and founder is the speaker who shares how the team reached it, in a session whose title begins "The 1% problem".